**Starting from no AI: the stance behind "AI Fluency for Creative Work"**

Claude Academy offers a course for creators called "AI Fluency for Creative Work." Its purpose is to equip people who make creative work with analytical tools, so that their decisions about using AI in their practice are informed and intentional.

The course sets its starting point at no AI use. A learner begins there, applies the tools that the course introduces, and lets that analysis settle two questions: whether to opt in to AI, and if so, how. AI therefore enters a practice only after the creator has examined the matter and chosen it.

Beginning without AI does not mean that the course expects learners to end without it. "No AI" and "AI integration" both count as legitimate outcomes. The test that the course applies concerns how the outcome was reached: it should be the result of analysis rather than a default. An illustrator who examines her practice and keeps AI out of it meets that test, and so does a songwriter who examines his practice and brings AI in. Someone who adopts or refuses AI without examining the choice has accepted a default in either case.

This stance also explains where the course puts its effort. Its work is upstream of prompting, meaning that it concerns the choices made before any instruction to an AI is written. In the course's view, the important decisions have already been made by the time a creator writes a prompt.